# Worked example: moving Claude Approvals to a new config repository

The github.com organization `acme` keeps its Claude Approvals organization policy in `claude-config`. It wants to use a repository owned by a second github.com organization, `acme-platform`. Repositories in `acme` currently use two shared names:

- `"@reviewers"`, a local (a named definition) in the organization's policy file
- `org/migrations`, a custom classifier saved in `.claude/classifiers/migrations/` of the config repository

**Who can make the move.** Dana, an Owner of the Claude organization, connects her GitHub account in the browser, which is required before she can pick another config repository. Her account has to be a member of `acme`, where the policy applies. Because a different github.com organization owns the new repository, it has to be a member of `acme-platform` too.

**Shared names.** A shared local or classifier is merged into the config repository before repositories refer to it. The team defines `reviewers` in the new organization policy file and merges it. The new repository now defines the same name, so the `"@reviewers"` references stay. The classifier is being retired, so the team removes each `org/migrations` reference from the repositories' policy files. The same order applies when deleting any shared local or classifier: references go first, or Approvals refuses the policy files that contain them.

**Repositories that lose coverage.** The new rules don't match `acme/sandbox`, which has no policy file of its own and will be left with no rules. Before the switch, the team checks how GitHub treats stale approvals there and stops requiring the **Claude Approvals** check.

**The switch and after.** Dana picks the new **Config repository** under **Organization settings > Claude Ship**. The team then dismisses Claude's approving reviews on the open pull requests in `acme/sandbox`.